In the latest version of Claude Mobile, the "Memory" switch in the "+" menu turns Claude's memory off for one chat. Start a new chat, tap "+" next to the message box, turn off "Memory" and close the sheet, then send your first message. If the switch isn't showing, tap "More" first. After the first message, the switch remains in the "+" menu (under "More" in some versions) but is locked. You can look at it whenever you want to confirm how the chat was set up, but you can't flip it.